Anthropic's webinar "Enterprise Transformation with Claude on AWS: Paths to Production" starts from the position that "There's no single path to running Claude on AWS." It names three things that decide what a company builds: what its compliance team needs, what its engineers are already using, and how many people across the company need access. The webinar then walks through the multiple ways of getting Claude into production on AWS.